The cloud sandbox, the isolated Linux container that each Claude Managed Agents (beta) session gets from a `type: cloud` environment, comes with software already in it. Common language runtimes, databases and command-line tools are preinstalled. The Cloud sandbox reference gives the full list of preinstalled packages, databases and utilities.